# Timeline: from access request to first renewed token

Adopting workload authorization grants (WAG) in Claude Managed Agents unfolds in stages. The feature lets an agent that acts for no particular user call an MCP server under its own identity.

**Stage 1: ask for access.** WAG is a beta that organizations request. If an identity provider is to decide which agents get access (itself a beta capability), name the provider in the request to obtain integration details. Data handling is also worth knowing at this point: like every Managed Agents sub-feature, WAG is not eligible for HIPAA, with `/v1/agents`, `/v1/sessions` and `/v1/environments` as the applicable endpoints.

**Stage 2: create the credential.** WAG runs on the Claude API with all models. The request needs the `managed-agents-2026-04-01` beta header.

```bash
curl --fail-with-body -sS \
  https://api.anthropic.com/v1/vaults/vlt_011CZkZDLs7fYzm1hXNPeRjv/credentials \
  -H "Authorization: Bearer $(ant auth print-credentials --access-token)" \
  -H "anthropic-version: 2026-10-21" \
  -H "anthropic-beta: managed-agents-2026-04-01" \
  -H "content-type: application/json" \
  -d '{
    "display_name": "Tickets",
    "auth": {
      "type": "wag",
      "mcp_server_url": "https://mcp.example.com/mcp",
      "scope": "tickets:read"
    }
  }'
```

Register the `issuer` URL from the response with the server's authorization server.

**Stage 3: the first call.** No access token is fetched until a call needs one. At that moment Anthropic obtains a token for this agent and this credential.

**Stage 4: more sessions.** Later sessions of the same agent that use the credential reuse that token. A different agent receives its own.

**Stage 5: renewal.** Anthropic requests a new token as expiry approaches or after a 401 from the server, and you have nothing to rotate.